Kenji maintains release automation for a game studio. He wants to tighten which outside jobs may obtain Claude API tokens, so he plans to send one changed condition and expects it to merge with the conditions already stored.

It will not merge. In the Claude API's beta Update Federation Rule endpoint (`POST /v1/organizations/federation_rules/{federation_rule_id}`, called with an `org:admin` OAuth token), `match` and `target` are replaced as whole objects when set. `match` holds the conditions that an external OIDC identity must meet, and every populated matcher field must pass. Kenji therefore resends each matcher that he wants to keep:

```json
{"match": {"audience": "YOUR_AUDIENCE", "subject_prefix": "repo:YOUR_ORG/"}}
```

`target`, the identity that tokens are minted for, is currently always a `service_account` target and is likewise swapped out entirely. The rule's `issuer_id` is immutable, so no update can point the rule at another issuer.